**Q: We already have DLP rules in Purview and policies for Copilot. Once we turn on label blocking, Claude follows those too, and users lose access to the blocked files?**

Neither happens. Sensitivity label blocking, in beta for Claude Enterprise plans, only compares Microsoft Purview sensitivity labels with the list your organization chose in Claude. It doesn't evaluate your Purview data loss prevention (DLP) policies, or policies you set for Microsoft Copilot.

People's access in Microsoft 365 stays the same as well. The setting limits what Claude can work with, and your users can still open the blocked content in Microsoft 365.